**How far off is `tiktoken` for Claude, really? I only need a ballpark.**

It runs low. `tiktoken`, which is OpenAI's tokenizer, undercounts Claude tokens by about 15-20% on typical text. On code or non-English input, the undercount is much larger. That makes a single correction factor unreliable: a multiplier tuned on ordinary English prose would still come up short on a source file or a document in another language.

For a number you can rely on, call the Claude API's `count_tokens` endpoint (`POST /v1/messages/count_tokens`) with the model ID you will use for inference, such as `claude-opus-5-6`. The accurate count is returned in the response's `input_tokens` field.